**Update Bundle Repositories and reused repository names**

Update Bundle Repositories accepts a repository's former name when a different repository has taken it, you're allowed to add that repository, and one of several cases holds. Three common ones follow:

* The request also contains the renamed repository's current name.
* The list holding the repository changed after the rename, so the Bundle stores the new name.
* The original repository was deleted or transferred.

Access then goes to the repository that took the name. This endpoint is part of the Claude Tag API, which is in beta for Claude Enterprise organizations only.